**Q: Our build machines and laptops can't reach GitHub. Can we still get Claude Code's code intelligence plugins?**

You can, but not by installing straight from the official marketplace. That marketplace, the catalog Claude Code installs official plugins from, is hosted on GitHub, so a command such as this one needs network access to GitHub:

```shell
/plugin install typescript-lsp@claude-plugins-official
```

On a restricted network, add the marketplace to Claude Code from a location you can reach: either an internal Git host or a local path. Keep in mind that code intelligence plugins, which connect Claude to a language server, also need that language's language server binary on each developer's machine, wherever the marketplace comes from.